Step 1 of the validate-data skill in Anthropic's Data Analyst plugin is the methodology review, which examines five things. Question framing asks whether the right question is answered and whether it could be interpreted differently. Data selection covers the tables or datasets and the time range. Population definition looks for unintended exclusions. Metric definitions should be clear, consistent and in line with how stakeholders understand them. Baseline and comparison asks whether time periods, cohort sizes and contexts are comparable.